**Q: Is there a time limit on the code Claude runs in Claude Code's Code Mode? My build is slow.**

Yes, unless the code can run in the background. Code Mode is an experimental Claude Code feature in which Claude writes JavaScript that makes its tool calls, and Claude Code runs that JavaScript in your session. When the code can't run in the background, you wait for it to finish, and it stops after ten minutes. For a slow build, a piece of code that needs longer than ten minutes would be stopped in that case, so weigh this limit before turning Code Mode on.